**Reporting how much token use varies across eval cases**

A mean alone does not show how far the lightest and heaviest cases of a Claude eval differ, so a cost estimate states `min / median / max`. The values are measured from the rows that the pilot run wrote. Each one sums the app's input and output tokens and, where a model acts as judge to grade outputs, that judge's input and output too. This figure is the estimate's tokens per case.